**Getting Intercom conversations into Claude**

*I assumed I'd have to export our Intercom chats to a file before Claude could look at them. Is that right?*

An export isn't necessary, because Claude can reach Intercom through a connector. Connectors give Claude access to the tools where your support and feedback data lives, so it can read and analyze that data. Open Settings > Connectors, find the Intercom connector and enable it. After that, ask for the conversations in your prompt, for example: "Pull all Intercom conversations from the past 90 days." Feedback that lives outside your connected tools, such as a survey CSV or interview PDFs, is uploaded to the chat separately so that Claude can analyze it alongside the Intercom data.